**Q: I'm building a plugin, and users will supply their connector's endpoint later. Will an entry with an empty `url` throw errors for everyone who installs it?**

It won't. Claude Code shows a remote MCP server whose `url` is empty as `not configured` in `/mcp`, in `claude mcp list`, and in the `/plugin` manager. It makes no connection attempt, and it doesn't report the entry as an error or a setup issue. A plugin can include this kind of placeholder for a connector that gets configured later.

A user who opens the server's detail view in `/mcp` reads `No URL configured for this server`. Setting the entry's `url` is what connects the server.